**Proofreading a wiki cheat sheet for the Anthropic SDKs**

A colleague drafted a cheat sheet for calling `claude-opus-5-6` on the Claude API from four languages. An editor went through it and found four mistakes.

*Draft: "Rust model constant: `Model::CLAUDE_OPUS_5_6`."* That spelling belongs to PHP. Rust's constant is PascalCase, `Model::ClaudeOpus5_6`. The upper-case name is right for three SDKs: `Model.CLAUDE_OPUS_5_6` in Java, `Model::CLAUDE_OPUS_5_6` in PHP and `Anthropic::Model::CLAUDE_OPUS_5_6` in Ruby.

*Draft: "PHP max tokens: `max_tokens: 1000`."* This is Ruby's keyword. PHP's named argument is `maxTokens: 1000`. The two builder-based SDKs use methods: `.maxTokens(1000)` for Java and `.max_tokens(1000)` for Rust.

*Draft: "Rust: pass the question string straight to `.messages(...)`."* The Rust quickstart wraps the text with `MessageParam::user` first and passes an array. The editor replaced the line with a full snippet:

```rust
use anthropic::{
    Client,
    types::messages::{MessageCreateParams, MessageParam, Model},
};

let question = MessageParam::user("Name three uses for baking soda.");
let params = MessageCreateParams::builder()
    .model(Model::ClaudeOpus5_6)
    .max_tokens(1000)
    .messages([question])
    .build();
```

*Draft: "Paste your API key into the client constructor."* None of the quickstarts does that. Rust calls `Client::from_env()?`, Ruby calls `Anthropic::Client.new`, PHP calls `new Client()` and Java calls `AnthropicOkHttpClient.fromEnv()`, all without a key. The SDKs read the `ANTHROPIC_API_KEY` environment variable automatically. If it is absent, they rely on the credentials from signing in with `ant auth login`.